The terminal window is closed, and a product manager has just asked a QA tester to send over the outcome of yesterday's moderation accuracy check. The tester does not want to run everything again only to copy text from the screen.

She has no need to, because the evaluation script in the content moderation cookbook of the anthropics/claude-cookbooks repository saves its output to a file. The script, `evaluation/run_eval.py`, runs the full moderation pipeline on labeled samples in all three domains, compares each decision to its expected label, and writes the results to `evaluation/results.json`. Both paths are relative to the cookbook folder from which the script is run, `capabilities/content_moderation/`, so the file's location in the repository is:

```
capabilities/content_moderation/evaluation/results.json
```

She attaches that JSON file to her reply to the product manager.